A travel planning service covers several countries, and some local tourism sites have accented or non-Latin characters in their addresses. The developer kept those addresses in a list for Messages API requests and now wants to reuse the list for an agent on Claude Managed Agents.

The list needs checking first. Web domain restrictions limit which sites `web_search` and `web_fetch` can reach, and the two APIs treat characters differently. The Messages API accepts Unicode entries, although it recommends against them. Managed Agents, in beta under the `managed-agents-2026-04-01` header, requires every domain in `allowed_domains` and `blocked_domains` to be ASCII.

Before copying the list to the agent toolset's `web_search` and `web_fetch` entries, the developer goes through it and makes sure that no entry contains a non-ASCII character. Keeping the Messages API list ASCII-only as well follows that API's recommendation.